**Similar names, different fields: reading stream deltas and webhooks from Claude Managed Agents in Go**

A Go service might show an agent's reply as it forms and also accept webhook deliveries over HTTP. Both paths in the Anthropic Go SDK's beta API produce a variable commonly named `event`, and each path reads a different field from it.

**On the stream.** Previews are requested when the stream is opened, by naming the delta type:

```go
stream := client.Beta.Sessions.Events.StreamEvents(ctx, session.ID, anthropic.BetaSessionEventStreamParams{
    EventDeltas: []anthropic.BetaManagedAgentsDeltaType{"agent.message"},
})
defer stream.Close()

var acc anthropic.BetaManagedAgentsEventAccumulator
for stream.Next() {
    event := stream.Current()
    acc.Accumulate(event)
    // on an event_delta: acc.AgentMessageText(event.EventID)
}
if err := stream.Err(); err != nil {
    panic(err)
}
```

The accumulator stitches the fragments together, so the service needs no string concatenation of its own. The field to remember is `EventID`: for an `event_delta`, passing `event.EventID` to `acc.AgentMessageText` returns the text of that agent message as far as it has arrived.

**In the webhook handler.** The event comes from `client.Beta.Webhooks.Unwrap(rawBody, r.Header)`, which verifies the signature against `ANTHROPIC_WEBHOOK_SIGNING_KEY` and parses the body. Once `err` has been checked, the kind of event is found under `Data`, and the handler branches with `switch event.Data.Type`.

| Situation | Field | Purpose |
|---|---|---|
| `event_delta` on a session stream | `event.EventID` | key for `acc.AgentMessageText`, which gives the text so far |
| Webhook returned by `Unwrap` | `event.Data.Type` | value to switch on to tell kinds of event apart |